**Q: Linux workstation, Claude Desktop, card says "This computer won't start Claude's SSH sign-in helper", details show `spawn EACCES`. Fix?**

The operating system is blocking `claude-ssh-askpass`, the helper program that shows the OpenSSH client's prompts on macOS and Linux. Until it runs, SSH sign-ins that need a password, a one-time code, or a key passphrase fail.

1. Select **View details** on the card and note the folder that it names.
2. Allow `claude-ssh-askpass` in that folder.
3. Because you see `spawn EACCES` on Linux, also confirm that the folder isn't mounted `noexec`.
4. Have the user try again.

Steps 1, 2 and 4 are the same on a Mac. The `noexec` check belongs to `spawn EACCES` on Linux.